# How to roll back an uploaded plugin or skill in a Claude organization

This procedure is for Owners of a Claude Team or Enterprise organization, and for Enterprise members whose role includes managing the organization's plugins. It applies only to items that the organization uploads. An item synced from a repository can't be reverted.

An uploaded item gains versions when someone opens its menu and selects **Upload new version**. If the newest upload misbehaves for members in claude.ai or Cowork, any earlier version can be made the one they get.

1. In **Organization settings**, go to the **Inventory** tab of **Plugins & skills**, or to the **Plugins** page.
2. Open the menu at the end of the item's row and select **Version history**. The version labeled **Current** is the one members have now.
3. To check what an older version would change, open that version's menu and select **Compare with current**.
4. Open the menu of the version you want, select **Revert to this version**, and confirm.

After you confirm, members receive the version you chose, and the **Current** label moves to it.

**Undoing the rollback.** A revert discards nothing, so the newer versions remain in the list. To move forward again, open the menu of a newer version and select **Make this the current version**. If you have built a corrected release instead, add it with **Upload new version**.

**Removing the item altogether.** If no version is worth keeping, the menu that holds **Upload new version** also has a delete option, which removes an item that the organization uploaded.